While reviewing a colleague's script that has Claude build quarterly workbooks, a data engineer notices that the request names the Excel ability but has no tools list. She wants to compare it with a working example.

The Claude Cookbook notebook "Claude Skills for financial applications" (October 15, 2025) includes the code execution tool in every Skills request, alongside the skills listed in `container`. The tool is declared with type `code_execution_20250825` and name `code_execution`. In the Anthropic Python SDK, the corrected request looks like this:

```python
response = client.beta.messages.create(
    model="claude-sonnet-5-5",
    max_tokens=4096,
    container={"skills": [
        {"type": "anthropic", "skill_id": "xlsx", "version": "latest"}
    ]},
    tools=[{"type": "code_execution_20250825", "name": "code_execution"}],
    messages=[{"role": "user", "content": prompt}],
    betas=["code-execution-2025-08-25", "files-api-2025-04-14", "skills-2025-10-02"],
)
```

She should copy the two date styles carefully. The tool type uses underscores and an unbroken date, whereas the beta name `code-execution-2025-08-25` uses hyphens.